**When Claude Haiku 5.5 lets a mismatched thinking block through, is it quietly discarded and free?**

Neither. Claude Haiku 5.5, like Claude Fable 5.1, Claude Opus 5.5, and Claude Sonnet 5.5, is marked "Possible 400 error" for the prefix check, the test that `system`, `tools`, and earlier messages are unchanged since a thinking block was produced. With the beta setting `prefix_mismatch_behavior` unset, a failing Messages request is either rejected with a 400 error or accepted. In the accepted case, the failing blocks reach the model like any other input and you're billed for them. The model then works from reasoning about content that has since changed. Write your code for both cases: catch the 400, and watch for failing thinking that got through.